**Preserved thinking and the per-message effort message**

Preserved thinking makes the position of a per-message effort message matter. Per-message effort is the Claude API beta (select models) in which a `system` message changes the effort level mid-conversation. On models with preserved thinking, three edits invalidate the thinking blocks located after that message: inserting it earlier in the conversation, moving it, or removing it. What the API then does with the invalidated blocks depends on `prefix_mismatch_behavior`.